**Q: Inherited a Claude project. It has a prompt, but no tests and no written goals. Tune first, fill the gaps later?**

Reverse that order. Prompt engineering for Claude rests on three things being in place:

1. A clear definition of the success criteria for the use case
2. Some ways to test empirically against those criteria
3. A first draft prompt to improve

When any of these is missing, spend time establishing it before you start prompt engineering. Your inherited prompt covers the third item, so the work ahead is defining success and building tests for it. Anthropic's page "Define success criteria and build evaluations" has tips and guidance. Had the draft been missing too, the Claude Cookbook's metaprompt recipe could generate one.